# Inventory: what goes and what stays when a Claude Managed Agents session is deleted

A team has an agent in Claude Managed Agents (beta) turn an uploaded spreadsheet into a report, and it removes each session afterward with the Python SDK:

```python
client.beta.sessions.delete(session.id)
```

There is no undo for this call.

**Removed for good**
- The session's record and its events.
- The sandbox associated with the session.
- Files that the session itself produced, such as the report. They are scoped to the session and disappear with its filesystem.

**Left untouched**
- Agents, environments, skills, vaults and memory stores, which are independent resources.
- Files you uploaded through the Files API, such as the spreadsheet.

Three checks belong ahead of the delete.

*Is the report saved?* Download it first. A file written as the final turn closes may need a few seconds after the status becomes `idle` before it shows in the session's file list, so confirm that every expected file is listed.

*Is the agent still executing?* A session in `running` status cannot be deleted. Send a lone `user.interrupt` event and wait for `idle`.

*Is a workflow run open?* A run can stay open while the session is `idle`. The delete might then fail with a 400 error, or it might go through, in which case no `workflow_run` event announces the end of the runs. Ask the agent to stop its runs with a `user.message`, or let each one end, and delete once the session is `idle`.

If the history might be needed later, archive the session instead, since archiving preserves it.